Someone moving a workload between Claude Platform products may notice cache reads and writes in a session's usage without having requested any caching. That is expected in Managed Agents, where prompt caching is permanently on and entries default to a 5-minute lifetime. The same developer writing direct Messages API calls has to ask for prefix reuse, and the opt-in is the `cache_control` field, set on blocks or at the top level.